Wherever Claude's fast mode (its faster inference configuration) is listed, one API always has it. Managed Agents has fast mode on only two platforms, whereas this API has it on the Claude API, on Claude Models on Google Cloud in Anthropic managed and Google managed forms, and on Microsoft Foundry under Azure and Anthropic hosting. That API is the Messages API. Check the model before switching platforms, because each one supports a different group: Claude Opus 5.6, say, appears only on Google Cloud.